Acknowledging a slow data export right away and delivering its output afterward depends on how you answer the call the first time. With async tools on the Claude Messages API (Claude Opus 4.8 and newer, such as `claude-opus-5-6`), that first `tool_result` block has to mark the call as unfinished and open to more results, and the marker is `status: "running"`. Wording in `content` can't do this: a first result with no `status` is final, whatever it says. Only calls to custom tools that the request defines qualify, the request needs the wait tool (`wait_20261101`) in `tools`, and batch processing doesn't support the feature.